# Questions and answers: two misconceptions about Zoom events

The partner-built Zoom plugin for Claude (GitHub repository anthropics/knowledge-work-plugins) has a guide on retrieving meeting details and subscribing to events. It lists two common pitfalls, and the answers below follow its account of them.

**Can I subscribe to events for meeting 123456789?**
The guide calls "Subscribe to Events for a Specific Meeting" a misconception. Most Zoom event systems are account-level, meaning a subscription receives events for all meetings in the account.

**How do I act on just one meeting?**
Filter events by meeting ID in your handler code, which is the code that receives the events.

**Could I switch webhooks on dynamically when the meeting starts?**
No. Webhooks, which are server-side HTTP events, are configured at app creation time.

**Should each meeting get its own webhook subscription?**
That is not how the guide describes them working. A single subscription already receives events for every meeting.

**Does it matter which event system I pick?**
It does. "All Events Are the Same" is the second misconception the guide names. Different event systems provide different event types, so the system has to be chosen to fit the use case.

**Are any two systems alike in what they send?**
Webhooks and WebSockets are. Webhooks report the meeting lifecycle, namely started, ended, participant_joined/left and recording_completed. WebSockets carry those same events, and what changes is that they arrive with lower latency.